"We're on Google Cloud" turns out to be too vague an answer when a developer of a crop-planning advisor asks whether Anthropic staff views of its Claude traffic can be recorded. Two offerings share nearly the same name, and Access Transparency, the feature that records such views, treats them differently.

Claude Models on Google Cloud (Google managed) is a partner-operated platform, as is Amazon Bedrock. Access Transparency does not cover either one, and the platform's own transparency controls are the place to turn.

Claude Models on Google Cloud (Anthropic managed) is different. If the organization has Enterprise Frontier Safeguards or Enterprise Data Controls, Access Transparency turns on automatically for a workspace there after certain steps are taken, with no request needed. The developer's first task is to confirm which offering the advisor uses.